`"enabled": False` on `web_search` and `web_fetch` removes both web tools from an agent that uses `agent_toolset_20260401`, the prebuilt toolset in Claude Managed Agents (beta). The quickstart agent is configured this way because its job, writing a short Python script, makes no use of the web. The rule behind the setting is to give an agent only the tools it needs.

```python
{
    "type": "agent_toolset_20260401",
    "configs": [
        {"name": "web_search", "enabled": False},
        {"name": "web_fetch", "enabled": False},
    ],
}
```